DocuSign needs an actual document to attach before it can route something for e-signature, and a job board's upload field or a funder portal's submission format may accept only a file. In these two situations, Anthropic's Small Business plugin produces a real file even when the owner asked for HTML only, because the destination's requirement wins. The instruction to Claude is to explain why a single time, in plain words. Both cases are listed under the override in the plugin's `shared/document-format.md`.